Consult rate, the frequency with which an executor model calls its advisor, determines whether the Claude advisor tool (beta) can help at all. Among Anthropic's measured pairings, only the one on an internal agentic-coding benchmark (Claude Opus 5.5 at `high` with a Claude Fable 5.1 advisor) consulted often: about 1.4 times per attempt, with 4% of attempts receiving no advice. Pairings on GPQA Diamond consulted on 0 of 198 questions and the Chartography pairing on 1 of 300 tasks. Those scored within run-to-run noise of the executor alone, or lower.